Two servers sit behind a car-sharing company's agents. The test server uses defaults, and the production server has single sign-on. A developer who obtained a sign-on token for production is about to paste it into the `x-api-key` header of the halt request she copied from testing.

That is the wrong place for it. In a pause request to a self-hosted Claude Managed Agents server, `x-api-key` holds the server API key, which is the usual form because a server has no single sign-on by default. A token travels in an `Authorization` header that replaces `x-api-key`:

```bash
curl "$ANTHROPIC_BASE_URL/v1/agents/agent_local_011CYm1BLqPXpQRk5khsSXrs/pause" \
  -sS \
  --fail-with-body \
  -X POST \
  -H "Authorization: Bearer $ANTHROPIC_AUTH_TOKEN" \
  -H "anthropic-version: 2026-10-21" \
  -H "anthropic-beta: managed-agents-2026-04-01"
```

The same swap applies to her later requests. The token must belong to an administrator or to the agent's creator.